Eight main headings organize an initiation report's table of contents. It opens with Executive Summary and Investment Thesis & Risks, moves to Company Overview and Growth Outlook & Drivers, then Financial Analysis & Performance and Industry Overview & Competitive Landscape, and closes with Valuation Analysis followed by Appendices & Disclosures. This list fills Page 2 of the report template that Anthropic includes in the initiating-coverage skill of the equity-research plugin in anthropics/financial-services.